**How to check a Claude Tag `auth` object against its size limits**

In the Claude Tag API, a beta available to Claude Enterprise organizations only, each credential in a Claude Tag Bundle has an `auth` object holding its secret and settings. A value outside a field limit gets a `400` response without an error code, so a check before sending tells you more precisely what is wrong.

The limits depend on the credential type:

- `bearer`: `headers` needs between 1 and 16 entries. A header's `name` may be 128 bytes and its `value` 8,192 bytes.
- `basic`: `username` takes 1–512 bytes, and `password` takes up to 8,192 bytes.
- `gcp_service_account_key` and `oauth2_jwt_bearer`: the secret, `key` or `private_key` respectively, may be up to 65,536 bytes.

This Python function tests those limits on a dictionary shaped like `auth`. It assumes that secrets are strings and uses UTF-8 to measure their byte length.

```python
def size(text):
    return len(text.encode("utf-8"))

def check_auth(auth):
    kind = auth["type"]
    if kind == "bearer":
        headers = auth["headers"]
        return 1 <= len(headers) <= 16 and all(
            size(h["name"]) <= 128 and size(h["value"]) <= 8192
            for h in headers
        )
    if kind == "basic":
        return 1 <= size(auth["username"]) <= 512 and size(auth["password"]) <= 8192
    if kind == "gcp_service_account_key":
        return size(auth["key"]) <= 65536
    if kind == "oauth2_jwt_bearer":
        return size(auth["private_key"]) <= 65536
    return False
```

The function encodes before counting because these limits are stated in bytes, and a character count can be lower than the byte count. A `True` result covers only the limits listed above. The API applies its other rules, such as those for hosts and paths, when it receives the request.